The ORTEX plugin for Claude is described in its Claude marketplace listing as read-only. The same listing states that ORTEX never places trades. What the plugin does is bring ORTEX's proprietary stock and financial data into Claude, such as short interest, cost to borrow, options data and prices, so by the listing's account its role is to supply data and not to execute orders.